**Q: Before I point Claude Cowork at my work files: what can it reach on my machine and online?**

For files, Claude can read and write only in folders you've connected. For the network, access follows the egress settings you've configured, meaning your permissions for outbound connections. Note the exception: those egress permissions don't apply to the web fetch or web search tools, or to MCPs, including Claude in Chrome. Web fetch runs server-side and is limited to search results and URLs you've shared.

Within the access you grant, Claude can take real actions on your behalf. Look over what it plans to do before you allow it to continue, and take extra care when the files involved are sensitive.